# Troubleshooting: A Claude Agent That Is Hard to Test and Sometimes Fails

**Symptoms**

Your application uses an agent, meaning that Claude has a set of basic tools and plans for itself how to use them. Some tasks end without a successful result, and you are struggling to write tests or add instrumentation that shows what happened.

**Cause**

Both symptoms match known downsides of the agent pattern. Agents complete tasks successfully at a lower rate than workflows do. They are also more challenging to instrument, test, and evaluate, because the developer often does not know which series of steps the agent will execute.

**Diagnosis**

Look at the tasks that the agent actually receives and ask whether you could have written down their steps in advance. If you could, the task is a candidate for a workflow, which is a predefined series of calls to Claude built for a known problem.

**Fix when the steps are knowable**

Replace the agent with a workflow for those tasks. This addresses the two symptoms in different ways:

- For failed tasks, a workflow lets Claude attend to one subtask per call, which generally raises accuracy. Execution also becomes more predictable and reliable.
- For testing, a workflow is far easier to evaluate because you know every exact step that will run.

**When the steps are not knowable**

If the path to a solution cannot be fixed beforehand, the agent may be the pattern you need. In that case, plan for the lower completion rate and the harder evaluation work as costs of the design.